**`/phone/common_areas` in the Zoom Phone API**

The path `/phone/common_areas` is the collection endpoint for common areas in the Zoom Phone API. A GET on it lists common areas and a POST adds one. Appending a `{commonAreaId}` addresses a single common area, which can then be read with GET, updated with PATCH or deleted with DELETE. The Zoom plugin's Phone reference in Anthropic's knowledge-work-plugins repository records these operation IDs:

```
GET    /phone/common_areas                 listCommonAreas
POST   /phone/common_areas                 addCommonArea
GET    /phone/common_areas/{commonAreaId}  getACommonArea
PATCH  /phone/common_areas/{commonAreaId}  updateCommonArea
DELETE /phone/common_areas/{commonAreaId}  deleteCommonArea
```